# Review checklist for an MCP TypeScript SDK v2 server

These five checks for a Model Context Protocol (MCP) server follow the Node/TypeScript SDK v2 guide in Anthropic's mcp-builder skill (anthropics/skills repository).

1. **Does anything print to stdout under stdio?** A server started with `serveStdio(createServer)` reads requests on stdin and answers on stdout. One `console.log` is enough to corrupt that JSON-RPC stream, so every log line should use `console.error`.

2. **Are the served hosts named?** `createMcpExpressApp()`, from `@modelcontextprotocol/express`, sets up `express.json()` and validates the `Host` and `Origin` headers when bound to localhost, which stops DNS rebinding attacks. A server bound to all interfaces should name its hosts:

```typescript
createMcpExpressApp({ host: "0.0.0.0", allowedHosts: ["mcp.example.com"] })
```

3. **Is a reachable route authenticated?** The handler that `createMcpHandler` returns does no token verification. Beyond localhost, `requireBearerAuth` (also from `@modelcontextprotocol/express`) goes in front of the route. Here `verifier` checks tokens, `serverUrl` is the server's URL and `nodeHandler` is the Express-adapted handler:

```typescript
const requireAuth = requireBearerAuth({ verifier, requiredScopes: ["mcp"], expectedResource: serverUrl });
app.all("/mcp", requireAuth, (req, res) => void nodeHandler(req, res, req.body));
```

4. **Can a URI variable escape the root directory?** When a variable in a resource template (a URI pattern such as `example://users/{userId}`) turns into a filesystem path, run it through `realpath` and refuse anything outside your root before the read.

5. **Do resource errors say what happened?** The guide's example throws `new ProtocolError(ProtocolErrorCode.InvalidParams, ...)` for a badly formed variable and reserves `new ResourceNotFoundError(uri.href)` for an upstream 404. Failures such as a 401, 429 or timeout keep their own error.